**Q: My unattended Claude Code session stalls whenever it hits an approval prompt. Do I have to move to `dontAsk`, or can I keep my current mode?**

You can keep it. Set `permissions.denyInsteadOfPrompting` to `true` in your user settings or in managed settings:

```json
{
  "permissions": {
    "denyInsteadOfPrompting": true
  }
}
```

With this key on, Claude Code denies calls that would wait on a permission prompt, so the unattended session keeps working. The calls in question are refused, not approved.

The difference from `dontAsk` is structural. `dontAsk` is a permission mode of its own, one of the six a session can be in. `permissions.denyInsteadOfPrompting` is a settings key that works alongside whichever permission mode the session is already using.